A university IT developer, Kwame, has a semester of lectures recorded and stored by Zoom. The faculty want fresh transcripts made with settings of their own, and he needs to work out which pieces do which job.

The partner-built Zoom plugin for Claude treats this as Zoom recording export plus re-transcription, the scenario for re-processing Zoom-managed recordings with one's own transcript settings. Its `scribe` skill lays out a chain of two skills. The first, `zoom-rest-api`, fetches or downloads the recordings. The second, `scribe`, transcribes the exported media with Zoom Scribe.

Kwame therefore plans the work in that order: get the lecture recordings out through `zoom-rest-api`, then pass the exported files to `scribe` with the transcript settings the faculty asked for.